# Decision guide: the fallback model rejects a setting in a fallback credit retry

With fallback credit, a beta feature of the Claude Messages API, a refusal can return a token that a retry on a fallback model redeems. The retry has to mirror the refused request, which is a problem when the fallback model doesn't accept one of its settings. What you can do depends on the setting, the platform and the beta that produced the token.

**Is the setting `speed: "fast"`?** Remove it. It may stay only where the fallback model has fast mode, and a retry can never add it. The `fallbacks` field comes out of every retry, whatever the model.

**Is it the top-level `output_config.effort`?** On the Claude API, Claude Platform on AWS and Microsoft Foundry, the retry can change it, add it or remove it. Two cases cancel this freedom: the token came from a message thread, or the retry also has to leave out `thinking` or `output_config.task_budget`.

**Did the refused request carry `server-side-fallback-2026-07-01`?** Its token lets the retry omit `thinking`, `output_config.effort` or `output_config.task_budget` when the fallback model rejects the value. Delete the field entirely, because putting a different value in its place isn't allowed under this rule.

**Was `thinking` absent from the refused request?** The retry may send this:

```json
{"thinking": {"type": "disabled"}}
```

It may not do so while also omitting a rejected field under the `server-side-fallback-2026-07-01` rule.

**Did none of these apply?** For a token from any other beta, a rejected setting other than effort or speed means that no valid redeeming retry exists. Send the retry without the token.